When its full-screen view is quit, `claude-security --tui` prints a summary along with the paths of the report files. The command's exit code describes how the Claude Security scan went:

- **0:** the scan is complete, or there was nothing to scan. Findings do not change this code.
- **1:** the scan is not complete.
- **2:** no scan started.